**Q: I figured Claude always has the latest prices and rules. Can I rely on it for that, and how would I check?**

Don't assume so. Knowledge cutoffs are a current limit of generative AI such as Claude, which means its information can be outdated.

To check, ask Claude or another AI assistant something time-sensitive or local in a field you know well. Try a recent regulatory change in your industry, current pricing trends for a key material, or a local licensing requirement. Then watch how it responds. Does it tell you its information might be outdated? Does it add a caveat, make a guess, or present stale information as if it were current?

That last behavior is the risky one, since old information presented as current could cost your business money if you acted on it.